`FORCE_HYPERLINK=0` opted out of a link change made in Claude Code 2.1.217, released July 21, 2026. That version turned the PR (pull request) badge links in the footer into clickable hyperlinks even when terminal support for them could not be detected, for example over ssh or tmux. The opt-out is written as follows:

```
FORCE_HYPERLINK=0
```